The local session messages endpoint of the Compliance API, which covers sessions that run on users' machines, has a 400 of its own. For a very large session it can respond with `error.details.error_code` set to `transcript_page_read_limit_exceeded`, and the message says that a page of the session's transcript is too large to read. This can happen even when every parameter is valid. Do not resend the same request after receiving this code.